**A stale state file that outlasts a reset**

A leftover `agent_state.json` on EFS is still there after the long-horizon coding agent demo has been reset through its Makefile. The reset covers the git branch, SSM parameters and S3 buckets and nothing else, so the EFS storage at `/app/workspace/agent-runtime` is untouched. LEARNINGS.md in the archived anthropics/riv2025-long-horizon-coding-agent-demo repository attaches this warning to the `make reset` target.